The `DisableKey` action on Claude Platform on AWS authorizes `DELETE /v1/organizations/external_keys/{id}`, which removes a customer-managed encryption key (CMEK) registration. While any workspace continues to use the key, the request is rejected. Although the HTTP method is `DELETE`, the IAM wildcard `Delete*` does not match this action, and neither do `Create*` or `Update*`. `RegisterKey` escapes the same three patterns. A policy that blocks every external key write denies `RegisterKey`, `UpdateKey`, and `DisableKey`.